# Decision guide: which control separates one Claude Code project from the others?

In Claude Code Projects (public beta), projects connect through messages and through access, and each has its own control. Both per-project controls are in **Project settings > General**, at claude.ai/code or in the desktop app.

**"This project shouldn't exchange messages with my other projects."**
Turn off **Let this project and other projects message each other**. Any **Always allow** choices the project had for messages are cleared at the same time. Messages between projects exist on Pro, Max, and Ultra plans, and on Team and Enterprise plans once an Owner turns on **Messages between projects**.

**"Claude elsewhere shouldn't read this project or change its threads."**
Turn off **Let Claude access this project from elsewhere**. With access on, Claude in every other project of yours can read this project's conversation, threads, files, instructions, and sometimes its project memory. It can also stop, rename, archive, or restore threads. Access is offered on Pro, Max, and Ultra plans and starts off for each project.

**"I want Claude Duet's Access all my projects switch on, with one project left out."**
The switch, in Claude Duet's settings, lets Claude in your projects access your other projects. A setting that merely shows as off doesn't block it when you never changed the setting, or when you turned access off in Claude Duet. Turn off **Let Claude access this project from elsewhere** in the project itself. When it already reads off, turn it on and back off. Claude Duet loses the project too.

**"I'll just turn the switch off afterward."**
That doesn't close anything. Projects the switch opened stay open.